**How does Claude Desktop know which region a model runs in when it swaps models?**

*Our Claude Desktop on third-party (3P) deployment sometimes moves work to another model without asking. I don't see a region field on the model entries. What is it going by?*

It goes by the model ID itself. When Claude Desktop on 3P switches work to another model from your `inferenceModels` list, it takes the region or gateway route from the parts of the ID that surround the model's name. In `eu.anthropic.claude-opus-5`, those parts are `eu.anthropic.`. These parts then decide which other IDs in your list can take over the work. Automatic switching exists in Claude Desktop 20.10192.0 or later, and it happens when a model is overloaded, fails, or has been removed from your list.